Anyone who wants Claude to read their text threads and save notes needs two extensions installed on a Mac. They are found inside the desktop app: a search for "Extensions" in Settings brings up a result to click, and the "Browse extensions" button there leads to the ones to install. Their names are "Read and Send iMessages" and "Read and Write Apple Notes", and the app that must be downloaded beforehand is Claude for Desktop.